**`BetaContentBlock` as a discriminated union (Anthropic C# SDK, beta)**

`BetaContentBlock` is a discriminated union, a type whose value is one of a fixed set of variants, and it has 18 of them. A beta Claude API response exposes its content as `IReadOnlyList<BetaContentBlock>`. To work with a specific variant, code calls a `TryPick*` method, which narrows the block and fills an `out` variable of the concrete type.

```csharp
foreach (BetaContentBlock block in resp.Content)
{
    if (block.TryPickCompaction(out BetaCompactionBlock? compaction)) { /* compaction block */ }
    else if (block.TryPickToolUse(out BetaToolUseBlock? tu)) { /* tool call */ }
}
```